A wedding photographer has spent a year with another AI assistant, which by now knows her packages, her editing preferences and how she words client emails. She is trying the Claude app and dreads teaching all of it again. She also wonders whether what Claude learns could be taken out later.

Claude's memory feature, which remembers a user's projects and preferences, allows movement in both directions. She can bring her memory details over from a different AI tool into Claude. She can also export her memory from Claude, either as a backup or for migration. Anthropic provides instructions for both, linked from its post "Bringing memory to Claude," dated September 11, 2025. Memory itself is optional and is turned on in Settings.